# `.env` and `access.json` Compared: State Files of the Telegram Plugin for Claude Code

Anthropic's Telegram plugin, published in the claude-plugins-official repository, stores its configuration in two files inside one state directory. They hold different things and are loaded on different schedules.

| | `.env` | `access.json` |
|---|---|---|
| Holds | `TELEGRAM_BOT_TOKEN` | The access policy |
| Changed through | `/telegram:configure <token>` | `/telegram:access` |
| When the server reads it | Once, at boot | Again on every inbound message |
| When a change applies | After a session restart or `/reload-plugins` | Immediately, with no restart |

**Location.** Both files sit in `~/.claude/channels/telegram` by default. Multi-bot or per-project setups can override this, and the `/telegram:configure` skill finds the real path as follows:

```bash
echo "${TELEGRAM_STATE_DIR:-${CLAUDE_CONFIG_DIR:-$HOME/.claude}/channels/telegram}"
```

The order of priority is `TELEGRAM_STATE_DIR`, then `CLAUDE_CONFIG_DIR`, then `$HOME/.claude`.

**Absence.** The channels directory may not exist until the server has run, so the skill treats a missing directory or file as "not configured" and not as an error. When `access.json` is absent, the defaults apply: `dmPolicy: "pairing"` and an empty allowlist, which is the list of allowed senders.

**Writing the token file.** The skill spells out how Claude should handle `.env` when given a token. Whitespace is trimmed, the directory is created with `mkdir -p`, and the `TELEGRAM_BOT_TOKEN=` line is added or updated unquoted while other keys are preserved. Claude then runs `chmod 600` on the file, as the token is a credential, shows the no-argument status, and tells the user that the token change needs a restart or reload.